**Q: I run an online shop. Am I right that the Automations.app analytics plugin can review my checkout and revenue numbers, working from aggregate data?**

Yes, that matches the `ga4-ecommerce-reporting` skill. It belongs to the Google Analytics Skills – Automations.app plugin in the Claude marketplace, and it analyzes purchases, checkout, products and revenue in Google Analytics 4 (GA4) using aggregate data. Three uses are named for it: ecommerce KPI reviews, reconciliation and instrumentation QA. A review of a shop's checkout and revenue figures falls under the first of those, since KPIs are key performance indicators.